A successful call to the Claude Messages API does not guarantee a finished answer. The text may have been cut at the token limit (`max_tokens`), a server-tool turn may be waiting to continue (`pause_turn`), Claude may want a tool run (`tool_use`), or it may have declined (`refusal`). Code that passes all four along as final output handles each of them wrongly. The routine safeguard is to inspect `stop_reason` wherever a response is processed.